**Vector retrieval plus LLM reranking: the two stages**

The reranking approach in the Claude Cookbook's "Retrieval augmented generation" (RAG) guide, published July 2, 2024, pairs two methods. Vector-based retrieval comes first and deliberately pulls more documents from the vector database than the answer needs. LLM reranking follows, meaning that a language model, Claude in this case, narrows the larger set to the most pertinent documents. The combination aims to give users responses that are more accurate and more appropriate to the context of their queries.